To summarize a school principal's weekly updates, Owen's one-click button in the Claude Agent SDK email-agent demo first has to find those messages. He was about to write his own mailbox client.

His TypeScript action handler, the function that runs on click, already receives an `ActionContext`, which is similar to the demo's `ListenerContext`. It carries the `sessionId` and an `emailAPI` for reading mail:

- `getInbox({ limit?, includeRead? })`
- `searchEmails(criteria)`
- `searchWithGmailQuery(query)`
- `getEmailsByIds(ids)`
- `getEmailById(id)`

The first four resolve to an array of `Email`. `getEmailById` resolves to either an `Email` or `null`, so Owen checks the value before using it:

```typescript
const recent = await context.emailAPI.getInbox({ limit: 20, includeRead: true });
const email = await context.emailAPI.getEmailById(params.emailId);
if (email === null) {
  return { success: false, message: "Email not found" };
}
```